**Q: On Google Cloud everything hangs off a project, so surely the project ID is all the Anthropic Terraform provider needs to find my Claude resources?**

A project alone isn't enough. For Claude Models on Google Cloud (Anthropic managed), three arguments are mandatory: `platform`, `google_cloud_project` and `workspace_id`.

```hcl
provider "anthropic" {
  platform             = "google_cloud"
  google_cloud_project = "my-project-id"
  workspace_id         = "wrkspc_01AbCdEf23GhIj"
}
```

Replace the project and workspace values with your own. You have three ways to get a workspace for that last argument. The Default Workspace works as it is. You can make another one in the Claude Console. Or Terraform can create one with the `anthropic_workspace` resource, provided that resource lives in a separate configuration from the one whose provider block uses the resulting ID.